The user cancels before anyone has approved the agent's custom tool call. Because the call is still waiting on the client's confirmation, an error result is the wrong response, even though a `user.custom_tool_result` with `is_error: true` is the usual way to end a custom tool call early. Claude Managed Agents sessions with async tools (beta) handle this case through the confirmation itself: the client denies the call.